Late on a Friday, a mobile engineer has several Claude Code agents working on their own while he does something else. One of them interrupts to ask for permission, and he realizes that the whole batch is heading in the wrong direction. He wants everything halted now, and he cannot remember the keys.

The shortcut is Ctrl+X Ctrl+K, which stops all background agents in Claude Code. Since version 2.1.290, he does not have to recall it from memory. That release, dated October 5, 2026, improved the permission prompts that background agents raise so that they showed the Ctrl+X Ctrl+K shortcut.

He should keep its scope in mind before pressing it: the shortcut stops every background agent, including ones other than the agent whose prompt is on screen. Running `claude --version` tells him whether his installation is recent enough to display the hint.